**Q: Did Anthropic ever write up how its own staff use Claude Code? What did it find?**

Yes. Anthropic published "How Anthropic teams use Claude Code" on July 24, 2025, after interviewing employees across the company about using the agentic coding tool at work. Many uses were predictable, such as debugging, navigating codebases and managing workflows. Others surprised Anthropic: lawyers built phone tree systems, marketers generated hundreds of ad variations in seconds, and data scientists created complex visualizations without knowing JavaScript. Anthropic concluded that agentic coding does more than speed up traditional development. In its view, it dissolves the boundary between technical and non-technical work, "turning anyone who can describe a problem into someone who can build a solution."